A freelance photographer has been handed a twelve-page agreement by a hotel chain. He can't tell which clauses matter, and he has not linked any of his business software to Claude.

The contract-review skill in the Claude Small Business plugin suits him, because it requires no connectors, the links that let skills read from outside tools. Docusign and Gmail are optional. The skill reads a contract and writes three things: a plain-English summary, a list of red flags, and a marked-up redline showing edits to the text.

The plugin calls for a Pro, Max, Ultra, Team or Enterprise plan. He opens Claude on the web or the desktop app, selects Customize in the left sidebar, then Plugins, opens Discover, selects Small Business, then Add. To run the skill, he types `/` and chooses contract-review, or asks Claude in plain words to review the contract.